Helen writes a Claude Code mod that adds rows to the conversation as work progresses. To confirm that they appear in the right order, she scrolls back through live sessions and reads them one by one.

The `claude-code/testing` kit, the library used by tests that `claude plugin test` runs, has a mock for this. `mock.session(on)` takes `on`, the test function argument that registers stubs, and returns a mock session. Its `appended()` method lists the rows the mod added with `$.session.append`, oldest first:

```typescript
const session = mock.session(on)
// fire the events that make the mod append rows
const rows = session.appended()
```

Helen can then check the rows and their order in a test with no session, sign-in, or network. `mock.session` requires Claude Code v2.1.293 or later, so she confirms her version first.